`modelcontextprotocol/experimental-ext-server-card` is the GitHub repository for the experimental MCP Server Card extension. The charter of the Model Context Protocol's Server Card Working Group lists it under Resources as the group's experimental extension repository, at https://github.com/modelcontextprotocol/experimental-ext-server-card. That Working Group defines what a Server Card is, its format, and how clients discover it.